A developer at a company that hosts game-character chatbots for studios is tidying a Terraform file and considers deleting a line he doesn't recognize. Meanwhile, the trust and safety lead wants to read flagged conversations when a studio's players might be abusing the bots.

The line belongs to the Terraform module for Enterprise Frontier Safeguards (EFS) on Claude models on Google Cloud (Google managed), in beta (Preview). It sits inside the `module "anthropic_cms"` block of `main.tf`:

```hcl
contents = "records_transcripts_cases"
```

He should keep it, because it lets the platform review possible misuse. With this setting, the company's Cloud Storage bucket holds three kinds of data. Records are encrypted copies of prompts and responses. Safety Cases are items for the platform to review. Readable text copies cover flagged prompts and responses, which is the material the safety lead asked for.